The Users group of Zoom Phone granular OAuth scopes, in the Zoom plugin's `granular-scopes.md` (Anthropic's knowledge-work-plugins repository), follows two patterns. Endpoints for a user's profile, profile settings, calling plan, shared access setting and customized outbound caller ID numbers each list three forms: an unsuffixed scope, an `:admin` version and a `:master` version. Endpoints for listing phone users, for batch operations and for user policy list just two forms, `:admin` and `:master`.